**Q: After we get Enterprise Frontier Safeguards access, are our Claude API prompts and responses stored? I figured we could browse them, and wipe them later by changing settings.**

They may be stored, but neither browsing nor wiping works that way. With access to Enterprise Frontier Safeguards (EFS, in beta), workspaces configured to retain data may keep copies of API requests and responses, whether in Anthropic-managed storage or in your own bucket.

Your team can read a copy in just two cases: you connect **Safety Case and Transcript storage**, or Anthropic flags that copy for your review.

Changing workspace or organization settings afterward doesn't remove copies that were already kept, so review retention settings before you accept the terms.